When just a few people in a Claude Enterprise organization want to stop Anthropic's emails about new features, tips, and occasional offers, each of them can use the unsubscribe link found in any marketing email, whenever they like. There is no way for an Owner to select those people, because the organization's control is organization-wide. That control is "Email updates from Anthropic," and for as long as it stays off, a member has no means of restarting the emails alone.